**Q: `ant` CLI, Okta token in a file, shell stays open for hours. Do I need to restart it to pick up a new token?**

A restart isn't needed, but the file has to be kept current. Under Workload Identity Federation, an Okta JWT is exchanged for a short-lived Anthropic access token for the Claude API. On every such exchange, the `ant` CLI reads the file named by `ANTHROPIC_IDENTITY_TOKEN_FILE` again, so whatever token is there at that moment is the one it uses. Okta does not place a token in your runtime the way AWS, Google Cloud or Kubernetes do. For a long-running shell, set up a timer that requests a new token from Okta's `/v1/token` endpoint and overwrites the file with it.